Running Claude inside the humanitarian organization Prosper Global means administering an Enterprise workspace, deciding through guidelines which data can be used, and connecting the teams that use Claude with legal and data protection colleagues. Those responsibilities belong to the AI Solutions and Delivery Manager, who sits in the Technology for Development group. According to Anthropic's Q&A with Prosper Global, that person is Nayid Orozco.